**Claude Code is answering me, great, but we have several Google Cloud projects. How can I tell which one it's really hitting?**

Run `/status` in Claude Code. When it's connected to Google Cloud's Agent Platform (Claude Models on Google Cloud, Google managed), the API provider line reads Google Vertex AI, the label Claude Code still uses for that platform. Three more lines give the details: GCP project shows your project ID, Default region shows your region, and Model shows the resolved model. Compare that project ID with the project where the Agent Platform API was turned on and the Claude models were enabled in Model Garden.